Claude model IDs are the strings passed to the `model` parameter of a Claude API call. The current model in each of Anthropic's four tiers has one:

- Claude Fable 5.1: `claude-fable-5-1`
- Claude Opus 5: `claude-opus-5`
- Claude Sonnet 5: `claude-sonnet-5`
- Claude Haiku 4.5: `claude-haiku-4-5`

In these four IDs the name is lowercase and joined with hyphens, and the dot in versions 5.1 and 4.5 is written as a hyphen.